**What a managed Claude Code sandboxing policy leaves to developers**

More writable paths for sandboxed shell commands remain within a developer's reach even when an organization requires Bash sandboxing in Claude Code through managed settings. A developer can grant them with the `--add-dir` flag, the `permissions.additionalDirectories` setting or `Edit` allow rules. Developers can also supplement the managed entries of six sandbox keys with entries of their own. Named by their path in the `sandbox` object, those keys are `ignoreViolations`, `excludedCommands`, `network.allowMachLookup`, `network.allowUnixSockets`, `filesystem.ask` and `filesystem.allowWrite`.